`estimateMonthlyCost(participantMinutes)` is the Zoom Video SDK cost calculator in the minutes-calculation guide of the partner-built Zoom plugin (anthropics/knowledge-work-plugins). Participant-minutes are the sum of each participant's session duration. The function applies graduated pricing: every tier in `PRICING_TIERS` (a list of `upTo` limits with example `pricePerMinute` rates) bills only the minutes that fall inside it, and the loop breaks once none remain. The total comes back in USD, rounded to two decimals.

```javascript
function estimateMonthlyCost(participantMinutes) {
  let remaining = participantMinutes;
  let totalCost = 0;
  let previousLimit = 0;
  
  for (const tier of PRICING_TIERS) {
    const tierMinutes = Math.min(remaining, tier.upTo - previousLimit);
    if (tierMinutes <= 0) break;
    
    totalCost += tierMinutes * tier.pricePerMinute;
    remaining -= tierMinutes;
    previousLimit = tier.upTo;
  }
  
  return {
    participantMinutes,
    estimatedCost: Math.round(totalCost * 100) / 100,
    currency: 'USD'
  };
}
```